**Taking back the access granted during setup**

The cloud admin at a mobile game studio is tidying an AWS account and finds a role named `AnthropicVerification`. A developer had it created months ago while linking the account to the studio's Anthropic organization. The admin asks whether it has to stay and, if not, how to remove it properly.

That role is the verification access: the setup that Anthropic checks when a cloud account is linked in the Verification Portal. You can remove this access at any time, on AWS, Google Cloud, or Microsoft Azure. The instructions are on the account's page in the portal, under **How to revoke**.

The developer opens portal.anthropic.com/linked-accounts, goes to the account's page, and passes those instructions to the admin. The account stays linked afterward, though an AWS account or Google Cloud project can't be refreshed until the access is granted again.